**How a changed bootstrap response reaches a running Claude Desktop app**

Claude Desktop re-checks its bootstrap server, the HTTPS endpoint that supplies each user's configuration, in the background. One changed response isn't enough to act on: a second check about 30 seconds later must return the same values. The change then follows one of three paths, depending on the setting. It applies without a restart, starts at once but still needs a restart, or applies only after a restart.

The first path covers a few settings, such as the banner, the display name, the token limit, `relaunchEnforcementHours`, and `configRecheckIntervalMinutes`. Version 20.3155.0 or later adds the egress allowlist. Version 20.10192.0 or later adds any change to `autoModeEnabled` and turning on `artifactsEnabled`, `artifactsDesignEnabled`, or `artifactsSlidesEnabled`. A feature that is turned on waits, however, if the same response changes a setting that needs a restart.

The restart-only path takes every setting that isn't on the other two. Inference credentials and local servers in `managedMcpServers` are examples, as is the model list before version 20.12914.0. The app prompts the user to restart. From version 1.40609.0, the user can keep working for `relaunchEnforcementHours`, which defaults to 24 hours. When that window closes, the app blocks further use until it restarts, and it relaunches itself after two minutes with no keyboard or pointer input and no Claude task running.

The server controls both timings. It returns `relaunchEnforcementHours` to change the window and `configRecheckIntervalMinutes` to change how often running apps look for a new response. On a device whose profile sets only app-behavior keys, the app can take these keys from the profile alone and ignore the values in the response.